"How does a run start, and where do I pick up the file?" asks a developer building a grant-summary tool for small nonprofits. He is working through launch-your-agent, Anthropic's reference Claude Code skill for building on Claude Managed Agents, and its default starting build answers both questions.

A run is kicked off with an Outcome, which states the task and what done looks like so that a grader can score the work. It is sent as the `user.define_outcome` event, carries a text rubric, and has its iteration bound set to `max_iterations: 3`.

For results, the agent writes its outputs to `/mnt/session/outputs/`, and the developer fetches them via the Files API. His grant summaries would land in that directory. This kickoff and output convention are part of what every build in the skill begins from, before anything is added for the particular job.